A developer running a recipe-planning app on the Claude API sees the monthly bill climb and is about to work through every money-saving tip she can find, top to bottom. She doesn't yet know which part of her requests is expensive.

Her first job is a token profile: a breakdown of where the tokens go. It can be measured or estimated. Measuring is preferred whenever the organization's access allows it, and it uses the Usage and Cost Analytics API, which reports real usage and cost figures. Without that access, she estimates the profile by reading the code that builds her requests.

Both routes serve one purpose. The cost levers that pay off, such as prompt caching, batch processing or trimming output, are decided by the shape of the workload. The list of levers that exist doesn't tell her which ones matter for a recipe planner.